**What's left to do after turning on `closed` mode?**

*I switched egress to `closed` for self-hosted Claude Managed Agents on Kubernetes, so exfiltration is off the table and we can start real jobs, right?*

Not yet, because data can still get out of a `closed` sandbox. That mode lets sandboxes reach your servers and the dispatcher, and code that brings its own key or token for your server can store data there. Complete three tasks before agents do real work:

- Check that pings are blocked, since some network plugins let them bypass network policies.
- Keep sandboxes off cluster DNS, because lookups can carry data out.
- Review the mode's other limits in the documentation that ships in your release's archive.